**Claude Tag generated a file for me in a Slack thread a while ago. I came back, replied, and the file is gone. What happened?**

The thread's sandbox was released when the conversation went quiet, and your reply built a fresh one. A sandbox is the temporary environment Claude Tag works in, one per Slack thread. Files that existed only inside it don't persist across that release and rebuild. What does persist is the thread itself, its visible work, and anything that was pushed to a branch, opened as a pull request, or posted into Slack. To keep generated files next time, ask Claude to push them to a branch or post them in the thread.